Dev, a freelance photographer, has just added a Canadian home loan comparison tool to Claude and is staring at an empty message box. He isn't sure how to phrase a request or how much detail to include.

The plugin he added, Ratehub Mortgage, has a Claude marketplace listing that offers three examples under "Try asking":

- "What are the lowest mortgage rates in Ontario right now?"
- "What is the best 5-year fixed rate from top 6 banks?"
- "Show me the best variable rate options for a $600K mortgage in B.C"

All three are ordinary sentences, and each narrows the search differently. The first names a province, Ontario. The second gives a term, a rate type and a group of lenders. The third combines a rate type, a mortgage amount and a province. Dev can use one as written or follow its pattern with his own details.